Crustdata's plugin for Claude does more than look up people, companies and jobs. It can search social posts, search the web and read web pages. It can also set up watches, which send new matches onward to one of three kinds of destination: a webhook, Slack or Google Chat.